The session budget of a multiagent Claude Managed Agents session is a single spend cap shared by all of its threads, and there are no per-thread caps. Each thread's consumption is priced at the list price of the model serving that thread. Threads pause independently of one another when the shared cap is reached.